**Q: Sketching our architecture: how many Anthropic federation rules should I plan for relative to Okta service apps?**

Plan one to one. For Workload Identity Federation (WIF) with Okta and the Claude API, the recommendation is a separate federation rule for each Okta service app rather than one rule shared across apps. Three service apps means three rules.

Each rule's `match` block, which defines the Okta tokens the rule accepts, should be locked to the narrowest scope that fits. Pin `subject_prefix` to that app's full Client ID without a trailing `*`, and match the `audience` configured on the authorization server. Take care not to omit `subject_prefix`: apps on one Okta authorization server share an issuer, so such a rule matches all of them.